**Q: Claude Code tells me my organization needs an API key. Do I have to leave the terminal and hunt around for one?**

You can start from the login flow in Claude Code. The message reads:

```
Your organization requires an API key. Create one, or ask your admin.
```

At the `/login` prompt, look at the Console sign-in options, which are the choices for signing in with an Anthropic Console account. Choose **Create an API key** from that list. That selection is the fix for this error. The message also names a second route, which is to ask your organization's admin.